During a timed quiz, a homework app must give hints and withhold final answers. Its developer slips "quiz mode: hints only" into the student's own message, where it ranks no higher than the student's next plea for the answer.

Claude Opus 5.6 does follow instructions found in user turns; the issue is priority. A `user` message is read as the end user speaking, a `system` message as the operator, meaning whoever runs the application. If the two disagree, the system instruction wins.

For a constraint that has to survive a contrary request, append a mid-conversation system message to `messages` in the Messages API:

```json
{"role": "system", "content": "Quiz mode is on. Give hints only, not final answers."}
```

It carries operator-level priority like the top-level `system` field, but avoids the prompt cache miss that editing that field would cause.